Kwame's MCP server sits behind a gateway, where most sessions open, make a call or two and close. His load tests hold a few long-lived sessions, so they look nothing like production.

The MCP Inspector's `--load-churn` fits this traffic. `--load-connections` opens its sessions once and keeps them, so session setup, per-session state and many short-lived sessions never come under load. With `--load-churn`, every worker connects, makes `--load-churn-calls` calls (default `1`), disconnects and starts over:

```bash
mcp-inspector --cli https://example.com/mcp --method tools/call --tool-name search \
  --tool-arg query=mcp --load --load-concurrency 20 --load-duration 30 \
  --load-churn
```

Churn works over HTTP and SSE only, because over stdio each connection would spawn its own server process. It can't be combined with `--load-connections`. Churned sessions use stored credentials only, so the CLI's first connection completes any sign-in.